From an empty PHP project to a working Claude API client, there are two steps. First, Composer pulls in Anthropic's official PHP SDK and Guzzle:

```bash
composer require "anthropic-ai/sdk" "guzzlehttp/guzzle"
```

Second, the client is created. No key has to be passed in, as long as the environment has `ANTHROPIC_API_KEY` set or some other credential is configured, for instance a profile from `ant auth login`. The class that finds the credential by itself is `Anthropic\Client`:

```php
use Anthropic\Client;

$client = new Client();
```